**Marking a failing automatic control Completed**

Attesting Completed on an automatic control with a failing check turns it to Passed on the Security posture page while the attestation is in effect. The Claude Compliance API disagrees and returns these fields for it, including when the check's own result is `review`:

```json
{"status": "failed", "rating": "failed", "attestation": null}
```

The same three values appear when a manual control, or an automatic control with a passing check, has an attestation in effect whose value is Failed, written `control_failed`.